A theater company wraps its season, and the stage manager tries to remove the show's channel from Claude Tag. The attempt is refused. She then deletes the channel in Slack, and it vanishes from the developer's channel list anyway.

Claude Tag read-only mode treats these paths differently. Removing a channel from Claude Tag is refused, unless the channel has a setting that stops the API from removing it. Deleting the channel in Slack is allowed and also removes it from Claude Tag. Workspaces follow a similar split: disconnecting a workspace or Enterprise Grid in claude.ai is refused, while uninstalling Claude's Slack app is allowed. The uninstall can disconnect a workspace and delete the workspace's data, so the developer should warn whoever administers Slack. The Claude Tag API is in beta, for Claude Enterprise organizations only.